**When a scheduled run inherits its permission mode**

Not every Claude Code cloud scheduled task run picks up a permission mode for a fresh session. Some runs take on the mode that an ongoing conversation has at that moment, so the thread's current setting governs how approvals are handled. This happens when the run continues a thread instead of opening a new session, which is possible for tasks in a project. Cloud scheduled tasks are a research preview feature that was earlier called routines.